**Is the skill working?**

When pull request reviewers keep raising findings that cite a policy after it was written as a Claude Code skill, there are two explanations: the skill fails to trigger, or its wording no longer matches the official policy. That count of findings is the lagging indicator, and it should head toward zero once the skill applies the policy during coding. The leading indicator is speed of update, read from the skill folder's PR as the gap between owner approval and merge.